**Keeping a Zoom plugin skill's fields and entrypoint correct before a merge**

Fields such as `triggers`, `argument-hint` and `user-invocable` are optional in a skill's frontmatter (the block between `---` lines that opens the file), but any that appear must stay accurate along with `name` and `description`. Each skill directory keeps `SKILL.md` as its entrypoint, and the contributor confirms that the edit landed in the right skill or product folder. These checks belong to the maintenance checklist run before merging documentation or skill changes in the partner-built Zoom plugin of anthropics/knowledge-work-plugins.